**Q: Ugh, I ran a code generator on Zoom's OpenAPI file and got errors. Is it me, or is this a known thing?**

It's a known thing. The OpenAPI reference in the partner-built Zoom plugin, in anthropics/knowledge-work-plugins, warns that Zoom's OpenAPI specs have known issues that may cause errors during code generation, and it pairs each with a workaround:

- For enum type mismatches, manually fix the integer/string enum definitions.
- For missing required fields, add the required fields to the generated models.
- For invalid syntax, validate and fix the JSON before generation.
- For outdated endpoints, supplement the generated client with manual API calls for new endpoints.

Note the timing: the syntax fix happens before you run the generator, while the required-fields fix is made in the models it produces.